**I figured Claude for Manufacturing prices the part first and adds a note later if a tolerance looks tight. Correct?**

The order is the reverse. The quote-build skill puts capability flags before any price. Claude carries over the intake form's `constraint_violations` and checks every tolerance on the geometry estimate against the demonstrated capability recorded in the Plant context. Any tolerance tighter than the plant has demonstrated on that process is flagged by name, value and capability on the internal sheet, and it also appears in the assumptions as a plain statement of what is quoted. The skill explains that pricing first and flagging after "is how a plant commits to a tolerance it has never held."